Environment variables, not constructor parameters, tell the Python client which project and workspace to use once an application has moved from Claude Models on Google Cloud (Google managed) to Claude Models on Google Cloud (Anthropic managed). You define the project and workspace ID in the environment first, then delete the values the old code passed in. The old `AnthropicVertex` import and constructor go away, and the class that reads the environment is `AnthropicGoogleCloud`:

```python
from anthropic import AnthropicGoogleCloud

client = AnthropicGoogleCloud()
```